The Desktop / CSV fallback is the part of the tax-season-organizer skill's connector query guide that covers missing connections. The skill belongs to Anthropic's small-business plugin, and its connectors are links to tools such as QuickBooks, Xero, PayPal and Stripe. If any connector is unavailable, the fallback tells Claude to ask the user for three exports: a profit and loss report (P&L) from their ledger as CSV, a transaction history from PayPal, and a payout report from Stripe.